# Design note: modeling the data controls response

Our client stores the `BetaGoogleManagedDataControls` object that the Claude API returns, in beta, for Claude on Google Cloud's Agent Platform. These are the modeling decisions.

**Treat both controls as tagged unions.** The `cmek` control covers the per-region key in the end customer's Google Cloud KMS, and `storage` covers the end customer's per-region Cloud Storage bucket. Each is `disabled` (off, with no keys or buckets) or `enabled` (at least one region has a key or bucket). We branch on `type` first.

**Put retired items on both branches.** The arrays `cmek.retired_keys` and `storage.retired_buckets` list what a region has retired, and they are present whether the control is enabled or disabled. They arrive with the earliest `expires_at` first, so we keep the order.

**Allow gaps in maps.** An enabled `storage` control's `buckets` map omits regions with no bucket, and its `status` map may lack regions that the organization is not offered.

**Store region codes as open strings.** Anthropic may add regions. Today the code follows the Google endpoint that a request is sent to. The US multi-region endpoint and regional endpoints of `us-` locations map to `us`. The EU multi-region endpoint and regional endpoints of `europe-` locations map to `eu`. The `asia-southeast1` regional endpoint maps to `sg`, and the global endpoint maps to `global`, wherever Google serves the request.

**Keep bucket check names open too.** A failed bucket check has a `check` value of `label_mismatch`, `location_mismatch`, `encryption`, `versioning`, `bucket_settings`, `lifecycle_rules`, `deletion_policy`, `grant_mismatch`, `kms_key_refused`, `probe_failed` or `project_not_verified`. Anthropic may add values, so unknown names must parse without error.